A startup founder sold exactly half of her company's outstanding shares to an investor and wonders whether a contributor agreement would group the two together. The Individual Contributor License Agreement (CLA) v2.2 for Anthropic's Claude for Financial Advisors project treats a contributing entity and the entities linked to it by control as a single Contributor, so the meaning of "control" decides the matter. The agreement lists three alternatives: (i) the power, direct or indirect, to cause the direction or management of the entity, whether by contract or otherwise; (ii) ownership of fifty percent (50%) or more of the outstanding shares; or (iii) beneficial ownership of the entity. Any one is enough. An investing entity that owns 50% of the outstanding shares meets the second test, because the threshold includes fifty percent itself.